**A timer next to the input box**

Mei tracks her freelance hours and wants a small timer to the right of where she types in Claude Code, plus a faint pattern in the empty parts of the screen.

Both are render sites, the interface extension points that a Claude Code mod (a plugin with hooks) handles as `e.component` values in a `ui.render` hook. `BesidePrompt` is a cell to the right of the prompt, and it renders on Desktop and in the Terminal in fullscreen rendering. `Underlay` is a layer visible only where the interface is blank, and it renders only in the Terminal in fullscreen rendering. Her pattern therefore won't show on Desktop, and neither site renders in VS Code.

`BesidePromptList` and `UnderlayList` are the order of those cells and layers, each rendering on the same apps as the site it orders. All four require Claude Code v2.1.331 or later.